**Q: After a Claude API call with tools, how do I tell whether Claude answered or wants my function run?**

Check the response's `stop_reason`. The Claude Cookbook recipe "Using a calculator tool with Claude" (April 3, 2024, Python SDK) treats the value `"tool_use"` as the signal that Claude is requesting a tool call:

```python
if message.stop_reason == "tool_use":
    # run the tool, then send its result in a second request
    ...
else:
    response = message
```

In this code, `message` is the object returned by the first `client.messages.create` call. When the stop reason is `"tool_use"`, the application runs the calculator and makes a second request carrying the result. With any other stop reason, the recipe skips the tool and uses the first response as the final answer.